A legal aid clinic director is short on staff and tempted to let clients question Claude on their own and treat its replies as the clinic's answer, with no attorney reading them.

Anthropic's June 2026 guidance on Claude for legal work points toward a different setup. Keeping a lawyer visibly directing the work, so that Claude's output is the attorney's draft and not a substitute for advice, strengthens attorney-client privilege and work-product protection. The same arrangement keeps AI use clear of unauthorized-practice concerns, which are surfacing where people use AI tools in place of a lawyer rather than under one.

At the clinic, that means attorneys direct what Claude works on, treat the results as their own drafts, and verify them against primary sources before advising clients. This is Anthropic's perspective and not legal advice.